**Q: Hi! New to cloud sessions in Claude Code. My installed mods haven't kicked in, and the log says `hooks modules a person installed wait for the rollout switch in this process`. Do I need to start over?**

Usually you don't. In a Claude Code cloud session, that refusal means your mods are waiting to load, and the fix is to send another message in the same session.

Two signs call for a new session instead of another message. One is that the refusal line also includes `could not be read`. The other is seeing the notice `Mods you installed aren't running in this session`. If either appears, start a new session.